The AllTrails connector served as Anthropic's example, in its April 23, 2026 announcement, of how connected apps appear dynamically in a Claude conversation. A user asks Claude to recommend a weekend hike, and AllTrails surfaces nearby trails that match the user's preferences. The user can then refine the recommendations by asking for something shorter, more scenic or dog-friendly, without leaving the thread.